**Reading the errors Claude shows for an MCP connector**

An MCP server becomes a connector when someone adds it to Claude on claude.ai or in the desktop app. It can be a custom connector or one listed in the directory. Failures show up at two moments: when the person connects the server and signs in, and later, in a conversation, when Claude calls one of the server's tools. The developer usually sees these errors first, while trying the server as a custom connector ahead of submission. After the connector is listed, its users see the same messages.

Three messages cover the main failures, and each one tells you how far Claude got.

- **"Couldn't reach the MCP server"**: Claude couldn't finish the connection handshake with the server.
- **"Authorization with the MCP server failed"**: the OAuth flow began and didn't complete, or the server URL redirects to a different host.
- **"Unexpected error while invoking tool"**: the connector is connected, but a call to a tool failed.

Several server-side causes sit behind each message, so the wording narrows the search without ending it. The first message is the easiest to misread. It sounds like a network outage, but it isn't always one, because Claude shows it whenever the handshake can't complete. A hostname that resolves to a private IP address produces it, and so does a firewall or web application firewall (WAF) that blocks traffic from Anthropic.

Some failures match none of the documented causes. In that case the developer runs the diagnostic checklist and then reports the problem to Anthropic, quoting the reference ID that came with the error.